**Q: Am I right that Bristol Myers Squibb uses Claude outside the lab too, for back-office things like HR and IT?**

Yes, though the use was at an early stage. According to Anthropic's case study on Bristol Myers Squibb (BMS), operations teams were beginning to query HR software and IT service management systems in plain language with Claude, without relying on engineering teams. This sat alongside the research uses at the pharmaceutical company, where researchers could query and analyze company data directly, and it fit BMS's goal of making siloed data accessible whichever function owns it.